**Can the Claude SDK run client-side in a browser, or does CORS block it?**

It can run in a browser. Since August 22, 2024, the Claude API has returned CORS (cross-origin resource sharing) headers in its responses, which is what makes browser usage of the SDK possible. You have to opt in, though. Set this option when you instantiate the SDK client:

```
dangerouslyAllowBrowser: true
```

Two pieces are involved: the Claude API sends the CORS headers, and your code sets `dangerouslyAllowBrowser` to `true` at the point where it creates the client. If you remember browser calls being unsupported, that predates the August 22, 2024 change.